Someone who wants Claude to look into YouTube keywords or trends, find outlier videos, or study channels and competitors can turn to a connector built for creator research. Transcripts, comments and performance data on YouTube fall within the same research scope. These capabilities are claimed by vidIQ, whose entry in the Claude marketplace lists each of them among the YouTube subjects that Claude can research once vidIQ is added.